`invalid_request_error` with status 400 is the Claude API's answer to a request body that is malformed JSON, to a parameter of the wrong type, and to an empty `messages` array. A typical type mistake is a string in a place where an integer is expected. None of these cases is retryable, so the request has to be corrected before it is sent again.